**Checklist: upgrading live thinking conversations when deployments span several platforms**

Use this list when conversations that began on one Claude model should continue on a newer one, and the client replays `thinking` blocks from earlier turns (preserved thinking).

1. **Name the producing model and the reading model.** An upgrade from the model a conversation started on brings the model check into play. This is the API's test of whether the model handling the request reads blocks made by the earlier model.

2. **Look up the pair.** A replayed block is readable by the model that produced it or by one of a fixed set of other models. Anthropic's Preserved thinking page lists the pairs in "Which model switches keep the reasoning on the Claude API". Claude Fable 5.1, for instance, reads blocks from Claude Opus 5 and Claude Fable 5.

3. **Use one compatibility table for all platforms.** If one model reads another's blocks, it does so wherever both models are offered, Amazon Bedrock and Microsoft Foundry included. Any per-platform list in team notes is out of date. Confirm that each platform offers both models.

4. **Keep the account rules in scope.** Preserved thinking's account rules still apply even though the platform makes no difference to the model pairing.

5. **Skip the retry path for rejected upgrades.** As of 2026-09-03, an upgrade does not fail the request; it returns 200. For an older model's blocks replayed to Claude Fable 5.1, the blocks are kept, counted in input tokens, and `input_transformations` is `[]`.

6. **Know what was tested.** The behavior was observed on the Claude API with `claude-opus-5`, `claude-opus-5-5`, `claude-fable-5` and `claude-fable-5-1`, in both `prefix_mismatch_behavior` modes (`"error"` and `"drop_block"`), and the Preserved thinking page states the same rules. Read that page for the current rule before rollout.